**We're about to ship a fairly experimental file handler next to a rock-solid prompt handler for Inference hooks. How far can the damage spread if the new code is flaky?**

It can reach everything. Inference hooks, a Claude Enterprise feature, keep one circuit breaker for prompt frames, tool call frames and file frames together, and a webhook failure on any of the three counts toward it. Sustained failures from the file handler alone can trip the breaker, which stops enforcement, so your healthy prompt and tool call checks stop too, and failure handling applies to every request.

One thing is excluded from the count: the test prompt that **Test connection** sends doesn't count toward the breaker.